A pharmacy-chain manager re-runs setup for a shift-handover summarizer and gets `user_profile_already_linked`, with a description starting `This user profile already has an active connection`. The on-call engineer reaches for the unlink control to clear it.

That would have a cost. In linked billing, a beta feature of Claude Platform OAuth, unlinking stops billing the profile's customer. The message means that the profile is already tied to another Claude organization, and the manager might be signed in to an account that can't approve for it.

The engineer first asks whether the customer wants to move to another organization. If they stay, the connection is kept, and any approval still needed comes from someone with the Admin or Billing role in the linked organization, using the same profile. If they want to move, the engineer follows the procedure for moving a customer to another organization.